The `"titles"` value of `display` turns on thinking titles:

```text
display: "titles"
```

With it, Claude Opus 5.6 can stream short titles that state what it's working on, which gives an interface something to show as progress. The titles take the place of the thinking summary, the output associated with `display: "summarized"`. Thinking titles are in beta on Claude 4 and later models.